**Q: I've never written a self-review before. If I use the self-assessment template from Anthropic's HR plugin, what will it ask me to fill in?**

A: The template comes from the `performance-review` skill in the human-resources plugin of anthropics/knowledge-work-plugins, and you get it with `/performance-review self-assessment`. It has six sections: Key Accomplishments, Goals Review, Growth Areas, Challenges, Goals for Next Period and Feedback for Manager.

Under Key Accomplishments you list your top 3-5 for the period and describe each by its situation, your contribution and the measurable impact. Goals Review is a table in which every goal from last period is marked Met, Exceeded or Missed, alongside evidence for how you know. Your goals for the next period should be specific and measurable. The last section asks how your manager can better support you.